**Q: What does a recommendation from the legal-builder-hub surfacer look like?**

On a strong match, the related-skills-surfacer skill in the legal-builder-hub plugin (Anthropic's claude-for-legal repository) outputs a short message built from this template:

> 💡 The community has a skill for this: **[name]** from [registry] — "[description]". `/legal-builder-hub:skill-installer [name]` to try it.

The message carries three details about the community skill: its name, the registry it comes from, and its description in quotation marks. It ends by pointing to `/legal-builder-hub:skill-installer [name]` as the command to try the skill. The surfacer itself installs nothing.